**Design note: a chat client for a Claude Managed Agents session with async tools**

Our chat application creates its sessions with `async_tools={"type": "enabled"}`. That lets the agent answer messages while tool calls are still running, and the client is split into three parts so that users get that benefit.

*The stream reader* consumes events and dispatches work. It never performs slow work itself. It has no script events to render: the agent writes scripts that call its tools and Anthropic's servers run them, but scripts do not appear in any event. The reader sees only the ordinary events of each call that runs.

*The input reader* lives outside the stream loop. Whenever the user types a message, it goes out at once through `events.send`. We do not queue messages until open calls finish.

*Background workers* run the slow tools so that the stream reader is always free. Two calls may be executing at the same moment, so resources shared between tools are guarded.

The stream reader also owns reconnection. A connection can drop, and after several minutes without an event the server can end the stream with no error, which can happen during one long call. The reader reconnects until the turn is over and consults the event history for anything missed.

For the exit condition we keep the idle-break gate, the rule that decides which idle events end the loop. An idle with `requires_action` means the reader continues. Every other idle ends the loop.